A service that calls Claude with a Workload Identity Federation token uses no API key, so a breakdown by key can't single out its traffic. The beta Usage and Cost Analytics API attributes those requests to the service account the token acts as, which appears when grouping by `actor`. The key dimension is empty for them, just as it is for other keyless requests like those sent from the Claude Console: such rows show `api_key_id: null`.